An in-house legal team that receives a proposal to use AI needs to know whether it is approved, allowed only on conditions, or not approved, and what has to happen next. It may also need to hand part of the question to privacy or product counsel. In Anthropic's claude-for-legal repository on GitHub, the skill that sorts proposals into those three classes by checking the team's own registry of use cases, lists conditions and next steps, and flags such handoffs is `use-case-triage`, in the ai-governance-legal plugin.